Whether an ordinary call that generates a Claude response qualifies for zero data retention (ZDR) depends in part on the model. Such standard calls go through the Messages API, whose ZDR status is "eligible". Models in the group called Covered Models are subject to restrictions, so a developer using one of them has to take those restrictions into account alongside the general eligibility.